The desktop MCP client that Hiro develops can now display a form when a server asks the user a question. What remains is packaging the answers, and he wonders whether an age or a ticked box must be converted to text first.

No conversion is needed. In the Model Context Protocol 2026-07-28 schema, the client answers an `elicitation/create` request with an `ElicitResult`. Its `action` field is required and records what the user did. Its `content` object is optional, and each value in it may be a string, a number, a boolean or an array of strings, matching the schema that the server requested. `content` appears only when the user accepted a form-mode request. Here the age stays a number:

```json
{
  "action": "accept",
  "content": {
    "name": "Monalisa Octocat",
    "email": "octocat@github.com",
    "age": 30
  }
}
```